Data handling for MCP tunnels on Claude Platform (research preview) has two points to know. First, the feature is not eligible for zero data retention (ZDR). Second, its transport runs over Cloudflare's network. Cloudflare receives connection metadata, but the request and response payloads exchanged with your Model Context Protocol (MCP) servers are unreadable to it. The reason is inner TLS, the encryption that starts at Anthropic's back end and terminates at your proxy using a certificate held only by you.